`resources.ARN` ties an AWS CloudTrail filter to your own key when you exclude the expected access-denied errors from Anthropic's checks on a customer-managed encryption key (CMEK) on Claude Platform and Claude Enterprise. It works together with two other fields, and an event is filtered out only when all three match:

| Field | Value |
| --- | --- |
| `resources.ARN` | `arn:aws:kms:<REGION>:<AWS_ACCOUNT_ID>:key/<KEY_ID>` |
| `userIdentity.accountId` | `915198916910` |
| `requestParameters.encryptionContext.associatedData` | `Y21lay12YWxpZGF0aW9u` |

The last row alone isn't enough, because any caller can set that value.